**Q: Client-side compaction, recent turns retained, no `compact-2026-09-04` beta. Options for preserved thinking?**

Preserved thinking on the Claude API (Claude Fable 5.1, Opus 5.5+ and others) invalidates thinking blocks whose earlier history was rewritten. Both keep-tail compaction (a summary plus the newest turns verbatim) and background compaction (a summary swapped in later) rewrite it. Four choices remain:

1. Move to server-side compaction or context editing, where your product can use them.
2. Use simple compaction: send the summary plus the new turn and replay nothing older.
3. Keep your scheme and strip thinking from the retained turns, deterministically, recording the strip.
4. Keep your scheme and send `drop_block`, which has the API drop the blocks that fail the check.

Whichever scheme you keep, measure it and record the decision.